The dashboard of the "Ship Your First Managed Agent" workshop, which teaches Claude Managed Agents, is started with one command:

```
streamlit run app.py
```

Its chat panel shows which of the workshop's four parts are on. The workshop's AGENTS.md also records where the agent finds the log: it is mounted in the container at `/mnt/session/uploads/app.log`.